**Harvey: A Legal AI Platform Powered by Claude**

Harvey is a legal AI platform that is powered by Claude and listed on the Claude Marketplace. The listing's headline pitch reads: "Research, draft, and review legal work faster, with agents built for lawyers."

The listing positions Harvey broadly, calling it "the operating system for legal and professional services." It names two groups of customers, global law firms and Fortune 500 enterprises, and four kinds of work that they use Harvey for: contract analysis, due diligence, compliance, and litigation.

Grounding is a central part of how the product is described. In this context, grounding means that the AI's output rests on identifiable materials. According to the listing, Harvey gives a team a direct path to handling complex legal workflows with purpose-built AI, and everything it does stays grounded in three bodies of material: the firm's own documents, the firm's precedents, and trusted legal sources. Precedents here are the firm's earlier documents that serve as models for new work.

Harvey can be bought through the Claude Marketplace. An organization that already has an Anthropic commitment can apply that commitment to the purchase, and the listing invites prospective buyers to contact the team to find the right path for their organization.